**Q: Two matrices with the same support have the same rank, don't they? A proof I'm reading relies on that.**

They need not. The math-olympiad plugin's verifier_patterns.md gives "rank depends only on monomial support" as a false lemma and refutes it with two 2×2 matrices of the same support:

```
[[1,1],[1,1]]    rank 1
[[1,1],[1,−1]]   rank 2
```

This is the example for Pattern 40, "One-line-proof-too-clean", which has the verifier state a proof's key step as a fully general lemma and try a 2×2 counterexample. In that example the specific case was still true, but for a different reason: sgn(π) = f(S)·g(T) factors. That factorization is the real proof, and the lemma about support is not.